**Worked example: trying a plugin from start to finish in one Claude Code session**

Dana works in an interactive Claude Code terminal session on v2.1.339 and wants to try `my-plugin`, published in a marketplace (a source of installable plugins) that she has not added.

```text
/plugin install my-plugin --marketplace your-org/your-marketplace
```

This form needs v2.1.275 or later. Claude Code first adds the marketplace, since it is missing, and then either installs the plugin or shows its details. With the marketplace already present she could have typed `/plugin install my-plugin@your-marketplace`, which installs at user scope from v2.1.339 on. The bare name would only open the details in the **Discover** tab, and `/plugin i` with no argument would open that tab itself.

She checks the state:

```text
/plugin ls --enabled
```

`ls` is the alias of `list`, which prints marketplace-installed plugins inline with version, scope and status; `--enabled` or `--disabled` narrows the output to one state. An entry marked `run /reload-plugins to apply` has an enable state that has not taken effect yet.

Next, `/plugin config my-plugin` opens the plugin's `userConfig` dialog, or says that the plugin declares none. To browse, `/plugin manage` shows the **Installed** tab. `/plugin errors` shows **Errors** where `/notifications` is available and `/plugin stats` shows **Stats** where `/skill-doctor` is; otherwise each opens **Discover**.

To pause the plugin she runs `/plugin disable my-plugin`, and `/plugin enable my-plugin` reverses that; both open it on the **Installed** or **Built-in** tab. Finally `/plugin uninstall my-plugin` opens **Installed** at the plugin and removes it. Using `disable`, `uninstall`, or `configure` on a plugin absent from **Installed** and not built in gives a message ending in `installed in this project`.